**Parallel workstreams in Cowork**

Claude Cowork can coordinate parallel workstreams within a reconciliation job. The capability applies when a user is catching up on several months of reconciliation. Claude can work through multiple months at the same time, for example analyzing January's transactions while it also works on February's.